`client.beta.sessions.threads.events` reads the events of one thread within a beta Managed Agents session in the Anthropic TypeScript SDK. It has two methods, and both take `threadID` first. The `list` method calls `GET /v1/sessions/{session_id}/threads/{thread_id}/events` and returns `BetaManagedAgentsSessionEventsPageCursor`; the `stream` method returns `BetaManagedAgentsStreamSessionThreadEvents`. Unlike `client.beta.sessions.events`, this namespace has no `send` method.

```
client.beta.sessions.threads.events.list(threadID, { ...params }) -> BetaManagedAgentsSessionEventsPageCursor
client.beta.sessions.threads.events.stream(threadID, { ...params }) -> BetaManagedAgentsStreamSessionThreadEvents
```